A biologist on a research team has a large dataset and wants an interactive chart for colleagues, but she has never built a web page and the engineering group is busy.

Under the heading "Everyone becomes more full-stack," Anthropic's 2026 Agentic Coding Trends Report describes people in her position. Its analysis of how teams use AI found that people augment their core expertise while expanding into adjacent domains. Research teams use AI to build frontend visualizations of their data, security teams use it to analyze unfamiliar code, and non-technical employees use it to debug network issues or perform data analysis. The report says this challenges the long-held assumption that serious development can happen only in an IDE (a programmer's editing environment) or that only professional engineers with specialized tools can solve problems with code.